For a Claude user who wants to check music charts, get song suggestions fitted to their taste, and look at their own listening habits, the Claude marketplace has a plugin that combines those three things. It can also play songs directly in the Melon app. That plugin is called Melon, and the charts it browses are Melon's own. According to the marketplace listing, it works only in Korean for now.